**What exactly sits on the server when I continue a Claude conversation by id?**
*Curious how this works! After the first turn I stop sending my system prompt and tool definitions, yet things keep going. Are those kept somewhere too, and who has the key?*

Yes, they are kept. With message threads, a beta feature of the Claude Messages API, the server holds the conversation, the system prompt, and the tools in memory. The `system` and `tools` values come from your create request, which is why continue requests leave them out. These contents are encrypted under a server-managed key. They never reach durable storage and are deleted no more than 1 hour after the thread's last use. Files are held by reference, so keep them available. Threads are not eligible for zero data retention.